**Q: I figure the merchant agent in commerce-agents is packaged roughly like the shopping one, with a core plus a piece per platform. Is that so?**

Yes. In anthropics/commerce-agents, `merchant-agent-core` (import `merchant_agent`) contains the merchant types, `MerchantBackend`, the prompt, tool contracts, change guardrails, gates and executor. `merchant-agent-runtime` (import `merchant_agent_runtime`) contains `MerchantAgent` and the analysis delegate on the Messages API. `merchant-agent-sdk` (import `merchant_agent_sdk`) is the Agent SDK version, and it comes with an approving console. For Managed Agents, the `merchant-agent/managed-agents/` directory, which has no pip package, holds a manifest, the merchant MCP server and a scheduled digest.